The JSON URL form is the request shape that the Zoom plugin's Fast Mode Node Example uses when no file has been uploaded to its `/transcribe` route. It suits a media file that is already accessible by URL. The proxy calls Zoom Scribe's transcribe endpoint with `Content-Type: application/json` and a body holding `file`, copied from `req.body.file`, and `config`, the transcription settings object.

```js
response = await fetch('https://api.zoom.us/v2/aiservices/scribe/transcribe', {
  method: 'POST',
  headers: {
    Authorization: `Bearer ${token}`,
    'Content-Type': 'application/json',
  },
  body: JSON.stringify({
    file: req.body.file,
    config,
  }),
});
```